**For a long-lived Claude Managed Agents session, which parts of the GitHub setup must I get right up front, and which can I fix later?**

Decide on the repositories up front. Each `github_repository` resource stays attached for the lifetime of the session, so changing which repos are mounted means creating a new session.

The token is the part you can change later. A mounted repository's `authorization_token`, its GitHub Personal Access Token, can be rotated while the session runs. In the TypeScript SDK:

```ts
await client.beta.sessions.resources.update(resource_id, {
  session_id,
  authorization_token,
});
```

`resource_id` is the `id` of the repository resource, which is returned at session creation and by `resources.list()`.